The web search tool is turned on for a Claude Messages API call by placing its definition in the request's `tools` array. The Python SDK example below sends a weather question to `claude-opus-5-6` with the basic version of the tool, `web_search_20250305`. It also sets the optional `max_uses` field, which caps the turn at five searches.

```python
client = anthropic.Anthropic()

response = client.messages.create(
    model="claude-opus-5-6",
    max_tokens=4096,
    messages=[{"role": "user", "content": "What's the weather in NYC?"}],
    tools=[{"type": "web_search_20250305", "name": "web_search", "max_uses": 5}],
)
print(response)
```